**Removing every trace of a throwaway test session**

After an experiment with Claude Managed Agents, a developer may want the session gone together with its event history, its checkpoints and the container in which its tools ran. A single operation removes all four, and the removal is permanent, so anything worth keeping should be retrieved first. Archive is a different operation, which makes a session read-only. The one that removes everything is Delete, available in the `ant` CLI as `ant beta:sessions delete --session-id "$SID"`, with the session ID in `SID`.